The Claude Team plan includes five members by default. Any member past those five occupies an additional seat. The distinction matters for billing: when a removed member held an additional seat beyond the default five, the organization receives a prorated credit for the current billing cycle. A team of seven, for instance, has the five included members plus two additional seats.